# Timeline: the life of an `anthropic_beta_bedrock_agent`

The Anthropic Terraform provider's `anthropic_beta_bedrock_agent` resource represents a Claude Managed Agents agent on Amazon Bedrock. Its read-only attributes and two optional arguments, `betas` and `deletion_protection`, matter at different stages.

**Creation.** The agent's `version` is 1. `created_at` records when version 1 was created and `created_by` records the caller, and both read the same on all later versions. `resource_arn` holds the ARN of the agent, which is not an IAM role's ARN and never changes. It is null if the agent was created without one. `archived_at` is null, and `deletion_protection` is `true` unless the configuration says otherwise.

**An update.** When an update changes the agent, `version` increments. `updated_at` shows when the current version was written.

**A change of beta headers.** `betas` lists extra values for the `anthropic-beta` header. They are sent on top of `managed-agents-2026-04-01`, which always goes out, and on top of the provider's own `betas`. Editing this list and nothing else updates the resource in place.

**A beta value stops working.** Should the API stop accepting one of the values, fix the list and then run:

```
terraform apply -refresh=false
```

**Retirement.** Destroying or replacing the agent archives it, and Terraform refuses both while protection is on. Set the argument as follows and apply that change first:

```terraform
deletion_protection = false
```

The destroy or replacement can follow. For an archived agent, `archived_at` gives the time it was archived.